A developer whose Zoom Meeting SDK integration cannot join a meeting, fails to authenticate, shows no video, plays no audio or misbehaves in a browser can look up the symptom in tables that pair it with a possible cause and a solution. Those tables, written for all platforms, make up much of `references/troubleshooting.md`, part of the `meeting-sdk` skill inside the partner-built Zoom plugin for Claude that Anthropic's `knowledge-work-plugins` repository on GitHub carries.